**Q: Our network team wants to block Anthropic's domains as soon as Claude Desktop points at our cloud provider. Will the history import still work?**

The sign-in import won't. While a user signs in and fetches an export, the import wizard in Claude Desktop on 3P (Claude Desktop on a third-party provider) needs access to these hosts:

- claude.ai
- hcaptcha.com
- *.hcaptcha.com
- api.anthropic.com
- storage.googleapis.com

Keep them open until your cutoff date, the last day users can access work in claude.ai. Importing an export file that has already been downloaded needs none of them. Some of these hosts can still be needed after the cutoff, depending on how you manage settings.